**Is there a single command to check a backup on Compose?**

*Self-hosted Claude Managed Agents, Docker Compose. One-liner for test-loading a backup?*

One chained command recreates a test database with the `_restored` suffix and loads the backup into it. Run it in the stack's Compose directory, and leave the stack running:

```bash
docker compose exec -T postgres sh -c 'psql -U "$POSTGRES_USER" -d postgres \
    -c "DROP DATABASE IF EXISTS ${POSTGRES_DB}_restored" -c "CREATE DATABASE ${POSTGRES_DB}_restored"' \
  && age -d -i cma-backup.agekey cma_server-<old-version>.dump.age \
  | docker compose exec -T postgres sh -c 'pg_restore -U "$POSTGRES_USER" -d "${POSTGRES_DB}_restored" --no-owner --exit-on-error'
```

Change only the two file names, to the paths of your backup key and backup. The container sets `$POSTGRES_USER` and `$POSTGRES_DB`, so leave them as written. The `age` tool needs version 1.4.0 or later. Never start a server on the test database.